Guests and people from another company who talk to Claude Tag in a Slack channel can ask it to repeat the instructions it follows, so anything written there should be fit for them to read. Where Claude can use a federated connection in that channel, they can likewise have it use the other connectors and repositories attached together with the connection. That set of items is the bundle, and it should contain nothing beyond what those people are allowed to use.